**Q: I came across something called deal-team-summary in Anthropic's legal tooling. What is it, and where does it live?**

It is a skill in the corporate-legal plugin, also titled the Corporate Counsel Plugin, in Anthropic's GitHub repository anthropics/claude-for-legal. The file is `corporate-legal/skills/deal-team-summary/SKILL.md`. Its job is to aggregate M&A diligence findings into a briefing for the deal team, pitched at what the skill calls "the right altitude for the audience." Leadership gets an exec summary, and the team gets a working summary. As with everything the plugin produces, the briefing is a draft for attorney review and is not a legal conclusion.